**Q: I'm new to this. When an MCP server wants a form filled in, how does my Claude Code hook know which fields it's asking for?**

Look at `requested_schema`. When an MCP server requests user input mid-task, Claude Code runs your `Elicitation` hook, and the most common request type is form mode. It arrives with `mode` set to `"form"` and a `requested_schema` object whose `properties` describe the fields. This request asks for a single string called `username`:

```json
{
  "session_id": "abc123",
  "transcript_path": "/Users/.../.claude/projects/.../00893aaf-19fa-41d2-8238-13269b9b3ca0.jsonl",
  "cwd": "/Users/...",
  "hook_event_name": "Elicitation",
  "mcp_server_name": "my-mcp-server",
  "message": "Please provide your username",
  "mode": "form",
  "requested_schema": {
    "type": "object",
    "properties": {
      "username": { "type": "string", "title": "Username" }
    }
  }
}
```

If your hook answers for the user, the keys in its `content` object are those property names.